**Recipe: one cached text, a list of questions, one Claude batch**

*Use when* many independent questions concern the same long text and the answers can arrive asynchronously. The recipe combines the Message Batches API with prompt caching in the Anthropic Python SDK.

*You need* a `client`, the imported types `Request` and `MessageCreateParamsNonStreaming`, the text in `large_document_text`, and a list named `questions`.

*Step 1: build the system prompt a single time.* The first block sets the role. The second carries the document and the `cache_control` marker that prompt caching uses.

```python
shared_system = [
    {"type": "text", "text": "You are a literary analyst."},
    {"type": "text", "text": large_document_text, "cache_control": {"type": "ephemeral"}}
]
```

*Step 2: reuse it in every request.*

```python
message_batch = client.messages.batches.create(
    requests=[
        Request(
            custom_id=f"analysis-{i}",
            params=MessageCreateParamsNonStreaming(
                model="claude-opus-5-6",
                max_tokens=16000,
                system=shared_system,
                messages=[{"role": "user", "content": question}]
            )
        )
        for i, question in enumerate(questions)
    ]
)
```

The loop variables show what varies. `i` feeds the `custom_id`, and `question` fills the user turn. The model, the 16000-token limit and the cached system blocks stay fixed from the first request to the last.

*Step 3: read the outcomes once `processing_status` is `"ended"`.*

```python
for result in client.messages.batches.results(message_batch.id):
    if result.result.type == "succeeded":
        msg = result.result.message
        print(result.custom_id, next((b.text for b in msg.content if b.type == "text"), ""))
```

Every yielded item names its request in `result.custom_id`, so `analysis-4` answers `questions[4]`. The outcome is in `result.result.type`. Like Anthropic's end-to-end example, this loop touches `result.result.message` only for succeeded items, which means that any other result prints nothing.